Last week Elif, a research lab's data engineer, found that her chain of Claude Code slash commands had picked up a half-written progress file left over from an old run. She wants the commands to share their progress reliably.

The plugin-dev plugin's command-development skill (anthropics/claude-plugins-official) gives five state management best practices for slash-command workflows in its advanced-workflows.md reference. State here is the information that a workflow carries from one command to the next.

1. **Persistent state**: use `.local.md` files, such as `.claude/deployment-state.local.md`.
2. **Atomic updates**: write complete state files atomically.
3. **State validation**: check the state file's format and completeness.
4. **Cleanup**: remove stale state files.
5. **Documentation**: document the state file formats.

Elif's problem touches three of these. Writing complete files atomically targets the half-written file, validation checks for an incomplete one, and cleanup removes leftovers from old runs. She also documents the format for her colleagues.